**`permissions.blockReadsOutsideWorkingDirectories` in Claude Code 2.1.327**

`permissions.blockReadsOutsideWorkingDirectories` is a Claude Code permission setting whose handling of Bash commands was tightened in version 2.1.327 (November 17, 2026). It began asking about more Bash commands in both bypass and auto modes, and denying some in auto mode. It also began refusing more Bash commands that name a path under a Read or Edit deny rule, in cases where it used to ask.